**`!unmute` in Claude Tag**

`!unmute` brings Claude back to a thread that was muted with `!mute`. Send it inside the thread:

```text
@Claude !unmute
```

It isn't the only way to unmute. A muted Claude Tag thread also unmutes when you @-mention Claude there with a request, so you don't need `!unmute` before asking something new. Checking on Claude with `@Claude !status` is different and leaves the thread muted.